Say a chat backend on Claude Fable 5.2 rewords its `system` prompt at turn five and resends the history, thinking blocks included. The request returns a 400 error, and retrying the same body gets nowhere. An edit to `tools` or to an earlier message has the same effect, because every `thinking` block is tied to the content before it. For self-built `messages` arrays, the remedy is an append-only history with `system` and `tools` held fixed all session. The validation that failed is called the prefix check.